**I need to fan a job out over many subagents, one per route file. How would I package that in a Claude Code plugin?**

Write a workflow, a `.js` file in the plugin's `workflows/` folder. It opens with a `meta` block, followed by a script body that orchestrates several subagents:

```javascript
export const meta = {
  name: 'audit-routes',
  description: 'Audit every route handler for missing auth checks',
}

const found = await agent('List every .ts file under src/routes/.', {
  schema: { type: 'object', required: ['files'], properties: { files: { type: 'array', items: { type: 'string' } } } },
})

const audits = await pipeline(found.files, file =>
  agent(`Audit ${file} for missing authentication checks.`, { label: file }),
)

return audits.filter(Boolean)
```

The first `agent()` call lists the files, and `pipeline()` then calls `agent()` for each one. In a plugin named `my-plugin`, this workflow runs as `/my-plugin:audit-routes`.